**Stopping app control in Claude Duet for Mac while folders stay on**

Claude's ability to click and type in apps, called computer use and currently in beta, can be switched off through a configuration profile without touching folder access in Claude Duet for Mac. The key for this is `computerUseEnabled` with the value `false`, enforced in a profile for the `com.anthropic.aibo.macOS` preference domain. An admin on Team, or on Enterprise in the private beta, shouldn't expect this key to stop Claude from searching and reading added folders, since folders aren't turned off by it.